A picture stored on local disk, such as `chart.png`, can be shown to Claude from C# by embedding it in the request. Read the file with `File.ReadAllBytes`, turn the bytes into text with `Convert.ToBase64String`, and declare the format as `MediaType.ImagePng`. In the Anthropic C# SDK, the encoded text and the format are set on a `Base64ImageSource`, which an `ImageBlockParam` wraps.

```csharp
string imageData = Convert.ToBase64String(File.ReadAllBytes("chart.png"));

var message = new UserMessageParam
{
    Content = new List<ContentBlockParam>
    {
        new ImageBlockParam { Source = new Base64ImageSource { Data = imageData, MediaType = MediaType.ImagePng } },
        new TextBlockParam { Text = "What does this chart show?" },
    },
};
```